Tenant-wide group settings and organization group settings are the two scopes for a directory group's values in Claude for Government Config. Tenant-wide group settings sit between the tenant and the organization in the chain of levels, and tenant administrators manage them. Organization group settings apply only to people who are members of both the group and the organization, and organization owners manage them for their own organization.